"Will this integration keep working exactly as written?" asks the product owner of a seed-catalog shop, after a developer demos gardeners creating accounts while they add the shop's connector in Claude.

The developer can't promise that. Signing in with Claude, which includes sign-up from a connector, is a Beta Service, meaning prerelease software. During the beta its endpoints, its parameters and its behavior can all change, and it might not be suitable for production use. The owner should weigh that before relying on it for real customers, and the developer should expect to revisit the code. On the contractual side, the feature is provided under the shop's agreement with Anthropic, such as the Commercial Terms of Service, together with the Service Specific Terms.